Before wiring Claude into a greenhouse monitoring dashboard, Yusuf wants to send one plain HTTP request from his laptop, with no library installed, and see a reply on the API version his team is adopting, `2026-10-21`.

A direct call to the Messages API does this. The request goes to `https://api.anthropic.com/v1/messages` with three headers: `x-api-key` carries the API key, `anthropic-version` selects the API version, and `content-type` declares JSON.

```bash
curl https://api.anthropic.com/v1/messages \
  -H "x-api-key: $ANTHROPIC_API_KEY" \
  -H "anthropic-version: 2026-10-21" \
  -H "content-type: application/json" \
  -d '{
    "model": "claude-opus-5-6",
    "max_tokens": 1024,
    "messages": [{"role": "user", "content": "Hello, Claude"}]
  }'
```

The JSON body names the model `claude-opus-5-6`, sets `max_tokens` to 1024, and holds a `messages` array with one user message. With no SDK involved, the `anthropic-version` header is how Yusuf chooses `2026-10-21`.